Opening an old bookmark or link to `console.anthropic.com` still works, though the browser ends up at a different domain. An automatic redirect has been in place since January 12, 2026, when the Claude Console was relocated during the consolidation of the Claude brand. The destination of that redirect, and the Console's current address, is `platform.claude.com`.